**`maxTokens`: the risk of a large value without streaming (Anthropic Java SDK)**

`maxTokens` is set on `MessageCreateParams.builder()` in the Anthropic Java SDK, and a large value is best avoided on non-streaming Claude API calls. Some networks might drop a connection that has been idle for a period of time. The request can then fail or time out, and no response from Anthropic reaches the application. For longer-running requests, consider streaming.

```java
MessageCreateParams params = MessageCreateParams.builder()
    .maxTokens(1024L) // use streaming before raising this to a large value
    .addUserMessage("Hello, Claude")
    .model(Model.CLAUDE_OPUS_5_6)
    .build();
```